Running `axt-verify` on a release that cannot rebuild a leaf version your Access Transparency transparency log (beta) is writing produces exit status `1`. Every event whose leaf (log entry) has that version is reported as a verification failure, including events that carry none of the version's optional fields. Leaves in versions the release does rebuild continue to verify. To clear the failures, run a release that rebuilds the version and give it the same `--state` file. The append-only check then continues from where your last run ended.